# Questions and answers: the three index fields in a search result citation

When `claude-opus-5-6` draws on a `search_result` block in the Claude Messages API and citations are enabled, it returns a citation of type `search_result_location`. Three of its fields are integers.

**Which field says what was cited?**
`search_result_index` picks the search result. `start_block_index` and `end_block_index` pick text blocks inside that result's `content` array, and `cited_text` holds exactly the text of those blocks.

**Why does a citation of one block show two different numbers?**
Counting starts at 0 and the end index is exclusive. In a result with three text blocks, a citation of the middle one looks like this:

```json
{
  "type": "search_result_location",
  "cited_text": "Rate Limits: The API allows 1000 requests per hour per key.",
  "source": "https://docs.company.com/api-guide",
  "title": "API Documentation",
  "search_result_index": 0,
  "start_block_index": 1,
  "end_block_index": 2
}
```

The range from 1 up to, but not including, 2 covers the second block only, so neither the first nor the third block appears in `cited_text`.

**Does `search_result_index` restart for each message or tool call?**
No. It counts every `search_result` block in the order the request presents them, whether a block sits directly in a user message or inside a `tool_result`. A pre-fetched result in the opening user message is 0, and a result that a tool returns afterward is 1.

**Where do these citation objects appear?**
The assistant's `content` is a series of text blocks. Those that draw on a search result have a `citations` array. Lead-ins and headings that join them arrive as text blocks without a `citations` field.